The send-events endpoint of Claude Managed Agents is the model for how a session's `initial_events` are handled. Each event in that creation-time array is treated exactly as if it had been posted to the endpoint immediately after the session was created, and the same per-event content rules apply. The platform works through the list in order, validating each event, persisting it and giving it a server-assigned ID, all before the create response returns.